A volunteer triaging bug reports for an agent-sandbox project is sorting a list into open problems, settled questions and unknowns. Two rows in the table he is reading have no number, and he is unsure where they belong.

The table is in ISSUES.md of the openshell-policy reference in anthropics/claude-quickstarts, which records findings from running that reference against NVIDIA OpenShell. Beside eight numbered issues, it has two unnumbered entries with different standing. Binary rules extending to child processes is marked as not an issue, so it goes with the settled questions. Sandbox JWT expiry is marked as not yet re-checked on OpenShell 0.1.2, the version on which the other findings were seen unless marked otherwise. That one belongs with the unknowns: the file neither confirms it nor rules it out for 0.1.2.